A 400 error comes back when a Claude for Government tenant usage key (beta) sends an Analytics API request that covers an organization excluded by its own **Config** settings. One fix is naming only the organizations to read:

```http
GET https://<claude-for-government-host>/gateway-api/v1/organizations/analytics/cost?starting_at=2026-10-01T00:00:00Z&ending_at=2026-11-01T00:00:00Z&organization_ids[]=org_00000000-0000-0000-0000-000000000000
x-api-key: <your-tenant-usage-key>
anthropic-beta: analytics-usage-cost-2026-08-24
```

This `organization_ids[]` approach carries a risk: unnamed organizations, including any created after the list was written, are silently dropped from the response. The other fix reads the remaining organizations without a list, by adding `allow_excluded_organizations=true`.